A developer updating older file-handling code for the Claude API does not have to work out the changes alone. Migration steps exist for the Files API, which is Claude's feature for file upload, download and use in messages. The string to look for in the existing code is `files-api-2025-04-14`, because that is the starting point from which the documented migration proceeds.